Midway through a document-processing session, Elena's host application lists a folder on a Model Context Protocol (MCP) server and spots a template that was not there when the user approved the workflow. Her first idea is to add it to the files the model can open.

The MCP Skills extension (`io.modelcontextprotocol/skills`) rules that out. The workflow is a skill, and her host retains its manifest, the file list with URIs, digests and sizes from the entry used to load it. A live `resources/directory/read` result must not be treated as extending that retained manifest, and newly listed files must not be exposed as part of the skill.

Reaching the new template takes an entry refresh, which Elena can do by calling `skills/get` with the skill's URI, plus any required user approval.